**Configuration review: restricting Claude Code dynamic workflows for one team (Claude Enterprise)**

*Stated goal:* stop the data team, whose members are on a custom role, from starting dynamic workflows. These are Claude Code runs that carry a large engineering task from start to finish in one session.

*Proposed change to `managed-settings.json`:*

```json
{
  "disableWorkflows": true
}
```

*Review comments*

**Scope is too wide.** The key and value are correct, but this setting disables dynamic workflows across the organization. It has the same reach as an owner going to Organization settings > Claude Code and toggling Workflows off. The engineering team still needs workflows for migrations, so this change would block them too.

**Use the role.** For members whose role is set to "Custom," the Claude Code dynamic workflows capability is additive: they can use it only if one of their roles grants it. Leave it off in the data team's role, and confirm that no other custom role held by those members grants it.

**The concern is valid.** Dynamic workflows are on by default for the whole Enterprise organization, and a single run can go on for hours while using more tokens than a typical session. Choosing which roles have access is the intended step.

**Where to look in the editor.** This switch is a capability. The role editor's Permissions, Connectors, and Models tabs are separate and handle admin permissions, connectors, and model access.

*Outcome:* withdraw the managed settings change and edit the role.